**A ticket gets escaped, a file being edited doesn't**

A coding agent reads both a customer's ticket and a source file that Claude will modify. The file must reach Claude unchanged, so its characters stay as they are. The ticket is third-party text, so its brackets are replaced first, as in this TypeScript line:

```typescript
const safe = ticket.replace(/</g, "&lt;").replace(/>/g, "&gt;");
```

This step, escaping angle brackets, is recommended for async tools on the Claude Messages API. It makes prompt injection less likely while leaving some risk in place.